**Why a headless Claude Code run still uses your hooks and CLAUDE.md**

Dropping the interactive UI does not drop your configuration. A one-shot Claude Code run still brings in the CLAUDE.md file, MCP servers, plugins, skills and hooks, exactly as a normal interactive session does. That is the default for the `-p` flag (short for `--print`), which starts headless mode. When you want a scripted run without any of that context, the flag to add alongside `-p` is `--bare`.